Yuki builds a desktop Model Context Protocol (MCP) client and is working on its authorization code. A colleague suggests copying an older project in which the client registers itself on the fly.

The older project uses Dynamic Client Registration, which the MCP specification now marks as Deprecated. It was deprecated in specification revision 2026-07-28 by PR #2858. Its earliest removal is the first revision released on or after 2027-07-28, when it becomes eligible for removal; the Core Maintainers make the actual decision and may remove it later.

The migration path is Client ID Metadata Documents. Since Yuki's client is a new implementation, it SHOULD NOT adopt Dynamic Client Registration and should be built on Client ID Metadata Documents instead. The colleague's older project, as an existing implementation, SHOULD migrate to them before the earliest removal.